`validate.sql` is the per-payer validation script run after claims are loaded for the fraud-detection skill in Anthropic's anthropics/healthcare repository. It covers four kinds of checks: row counts compared with the payer's raw data, the null rate for each required column, format checks, and a referential check that every `claim_lines.claim_id` exists in `claims`. The required columns checked for nulls are `claim_id`, `billing_npi`, `hcpcs`, `dos_from` and `allowed_amount`.